Needs change after setup: a Google Cloud project may have to point at a different Anthropic organization, or a growing Amazon Bedrock deployment may need more linked AWS accounts than allowed. Neither change to these links, which connect accounts and projects to the organization that creates your Claude user profiles, can be made in the Verification Portal. The portal refuses anything already linked to another organization and limits the number of links, and you can't unlink an account or project yourself. The party to ask in both cases is your Anthropic account team.